**Should my forecast count only brand-new sessions?**

*Experienced with usage forecasting, less so with this feature. For daily risk detection on self-hosted Claude Managed Agents I'm multiplying sessions created per day by a review cost. Am I missing anything?*

You're missing changed sessions. The daily risk detection check in self-hosted Claude Managed Agents reviews two groups: sessions that are new since the last check, and sessions that changed since the last check. A forecast built only on newly created sessions leaves out the second group. The starting point for both is the last check. Model the first check on its own, because it reviews sessions from the last 28 days. Each review calls Claude Haiku 5.5 through your server's inference provider, which bills for it.